A solo practitioner or small firm has no hierarchy, so privacy-legal setup leaves out the internal escalation chain for them. Outside counsel or "no further escalation" goes into the "escalate to" column, and where it applies, "consult outside counsel" takes the place of "escalate to GC" (general counsel) when negotiating a data processing agreement (DPA). Users at midsize or large firms are instead asked who signs off above them, what the billing thresholds are and how the approval chain runs. Both paths are set out in the plugin's `cold-start-interview` skill in Anthropic's claude-for-legal GitHub repository.